One call in application code can turn into several requests when Claude refuses and the SDK tries other models. To capture each of those attempts in a log, add your own SDK middleware to the client and register it after the client-side fallback middleware. In that position it sees all of the requests. Client-side fallback, the feature that produces these retries on the models you list, is in beta on Claude Platform.